**Reusing a server object that already exists**

Months ago, Tomasz wrote a tool server for his lab's sample tracker using the `mcp.server.Server` class. Now he is building an agent with the Python Agent SDK and wants that same object to run inside the agent's process, without rewriting his tools.

The usual route to an in-process MCP server configuration is `create_sdk_mcp_server()`, but the SDK also accepts a hand-written `McpSdkServerConfig` dict that carries his own object. He must set all three fields: `type` as `"sdk"`, `name` as a string, and `instance` as his `mcp.server.Server` object.

```python
def in_process_config(server):
    # server is an existing mcp.server.Server object
    return {
        "type": "sdk",
        "name": "sample-tracker",
        "instance": server,
    }
```

None of the three keys is optional in `McpSdkServerConfig`, so a dict with only `instance` is incomplete.